The Identity providers page at admin.claude.com lists each SSO (single sign-on) and SCIM (directory sync) configuration connected to a parent organization in Claude centralized management, in beta on Enterprise plans. Each configuration shows its sign-in status, directory sync status, and domains. Inside one, "Manage SSO" opens the setup portal to review or change the SAML or OIDC connection. Below it, admins choose who can sign in with that provider and whether it appears on the sign-in page. "Set up directory sync" opens the portal to connect SCIM, and once connected, "Resync now" pulls the latest changes.